**Does this certificate cover my routes and fit its key?**

Before deploying your own server certificate on a Claude Enterprise MCP tunnel, you need to know that it names your routes and pairs with `tls.key`. Coverage is proven by `DNS:` entries, either one for every route's hostname or your tunnel domain's wildcard. Pairing is proven when `key matches` appears and you're never asked for a passphrase. These OpenSSL 3 shell commands, run beside the files, are the hostname check and the key check:

```bash
openssl x509 -in tls.crt -noout -ext subjectAltName
[ "$(openssl x509 -in tls.crt -noout -pubkey)" = "$(openssl pkey -in tls.key -pubout)" ] && echo "key matches"
```